Concise is one of Claude Code's built-in output styles. In it, the first sentence of a response states what happened or what the answer is. Claude leaves out the lead-in, the step-by-step narration, and the closing recap, and a simple question gets an answer of one to three sentences. The engineering work is done as thoroughly as in the Default style. Requested explanations and content you need in order to act safely still appear at full length.